`disabledBuiltinTools` is a Claude Desktop policy key that takes a list of tool names, written as a string. Listing `WebSearch` stops Claude from searching the web in Cowork (local mode) tasks and Code tab sessions on that computer once the member restarts Claude Desktop. A value that Claude Desktop can't read as a list turns off every built-in tool.

macOS, in the profile for the `com.anthropic.claudefordesktop` preference domain:

```xml
<key>disabledBuiltinTools</key>
<string>["WebSearch"]</string>
```

Windows, under `HKLM\SOFTWARE\Policies\Claude`:

```reg
"disabledBuiltinTools"="[\"WebSearch\"]"
```